A developer of a tabletop-game scheduling site is ready to register it so players can log in with their Claude accounts. For signing in with Claude (beta), she opens the OAuth apps page in the Claude Console, clicks **Create**, and enters four values:

* **App name:** the name players see when they approve a sign-in.
* **What the app can do:** only **Sign in with Claude for individuals**.
* **Authentication mode:** the client type, confidential or public.
* **Redirect URI:** the address that the browser returns to after sign-in, in the product or on a connector's authorization server.

She must also select the checkbox that accepts the Linked Identity Terms, the terms for signing in with Claude, on behalf of her organization. A confidential client then clicks **Continue** and **Skip for now**; a public client clicks **Create**.